**After a model switch, clicks start missing**

A team sizes its screenshots for a high-resolution-tier Claude model and later moves to a standard-tier one. Requests still succeed, but the server may now downsize the images, so the returned coordinates no longer match the team's files. Adding a new image supplier can cause the same quiet failure. To get a visible error in place of silent drift, mark the image content block in the Messages request with the optional `transformations` field.

```json
{
  "type": "image",
  "source": { "type": "base64", "media_type": "image/png", "data": "..." },
  "transformations": { "oversized_image": "error" }
}
```